The README of the Anthropic Computer Use Demo labels computer use, the capability by which Claude controls a desktop computer, as a beta feature. It cautions that computer use "poses unique risks that are distinct from standard API features or chat interfaces" and that those risks are heightened when computer use interacts with the internet. The README also notes that the Beta API used in the reference implementation is subject to change, and it points to the API release notes for up-to-date information.